Claude Code's system prompt carries built-in instructions about commit and pull request workflows. Taking those instructions out became possible on March 5, 2026, when version 2.1.69 was released. Two controls were provided for it, one in the environment and one in settings. The environment variable was `CLAUDE_CODE_DISABLE_GIT_INSTRUCTIONS`, and the setting was `includeGitInstructions`.